Checking a code example against the API docs, pulling data out of pricing pages, and gathering sources for a fact check or competitor analysis are three kinds of work that depend on reading the web. All three appear as recommended tasks in the Claude marketplace listing for Parallel, a plugin that searches, researches and scrapes public pages.